An admin for a real estate listing generator wants one Claude Platform workspace to stop writing to the company's Amazon S3 bucket, and she is searching the Claude Console for where to disconnect it.

The workspace uses customer-owned storage with Enterprise Frontier Safeguards (EFS), a beta feature, and the control is a choice between cards. On the workspace's Data retention page, at https://platform.claude.com/data-controls/retention, she selects a card other than **Enterprise Frontier Safeguards** and saves. That takes the bucket off the workspace. Because the workspace then stops sending Sealed Safety Data to the bucket, it leaves EFS.

The card she picks can change another setting. By default, the **Anthropic managed** card turns Anthropic Human Review back on, so she considers that before saving. If other workspaces use the same bucket and the company is retiring it, she repeats the change in each of them.